A museum's cataloging tool asks Claude to pull every object record out of a large archive inventory. The developer wants a response of up to 300,000 tokens and plans to add the `output-300k-2026-03-24` beta header to the ordinary, immediate-response Messages call that the tool already makes.

That plan misses two conditions. The header enables extended output, a beta that works only on the Message Batches API, where requests are submitted for asynchronous processing and results are retrieved afterward. The extraction therefore has to become a batch request, even if the batch holds a single item.

The second condition is the model. It needs a batches ceiling in the output limits table. Claude Opus 5.5 (`claude-opus-5-5`) qualifies, so the developer can submit a batch with that model, the header and `max_tokens` set to 300,000.